How large can the replacement Helm install be while the old one still runs on an MCP tunnel in Claude Enterprise? It can have only what fits within three tunnel clients, meaning pods and hosts summed over all installs. One default install takes two, which leaves `1`. That smaller size needn't be permanent: once the old install is gone, matching its value and applying the change is optional. In a certificate option change, the Helm setting behind both decisions is `gateway.replicaCount`.